A podcast producer gets good show notes and segment outlines from an AI system. On the night before an episode goes out under her name, she realizes she never chose which parts of the show should remain hers, or considered what she is answerable for once listeners hear it.

Those questions belong to the outer loop of Anthropic's 4D Framework for AI Fluency. The outer loop joins two competencies, Delegation and Diligence, and runs around the work. It covers the decisions about what gets handed over and what stays yours, along with the responsibilities you carry when the work goes into the world. She can write down which tasks she hands to the AI, which she keeps, and what she is responsible for at release. Claude Academy's AI Fluency for Creative Work course teaches this loop.